**Moving a computer use agent to a newer model**

Switching a desktop agent to Claude Opus 5.6 takes more than a model change if the agent uses one of the earlier beta computer use versions, `computer_20251124` or `computer_20250124`. Staying on a model listed for your version needs no work. A model that accepts only the newer format needs the integration upgraded first, with the edits, including those to the beta header, the `tools` entry, the agent loop and the tool results, applied as one set. The upgrade target is `computer_toolset_20260801`.